On call after an outage, Hana wants Claude Code to comb through a huge log file and tell her the root cause. She doesn't want the raw log lines crowding the conversation where she'll write the fix, and she doesn't want editing tools available during the search.

A subagent fits. Subagents are specialized assistants that run in their own context window with a custom system prompt, specific tool access, and the user's permission rules. One is the better choice over the main conversation when any of these holds:

* The task produces verbose output that isn't needed in the main context.
* The tools available for the task should be limited.
* The work is self-contained and can return a summary.

Hana's job meets all three. She can ask Claude to use a subagent with limited tools to process the logs and report only a summary.